Before agreeing to head a Model Context Protocol (MCP) group that writes proposals and reference code, Noor, a freelance developer who bills by the hour, needs to know how much of her week it would take.

Such a group is a Working Group (WG), and SEP-2149, the governance proposal created on 2025-01-15 with Final status, gives a figure. WG Leads must commit 2-3 hours per week to Working Group activities. This is an additional requirement on top of those that WG Leads share with Interest Group Facilitators, the leaders of discussion-focused groups, such as holding at least Member status on the MCP Contributor Ladder and committing to run the group's operations. Noor should set aside 2-3 hours weekly before accepting. Since SEP-2149 records the design as accepted, the current MCP specification and changelog carry the authoritative requirements.